**Odd one: our KMS went down, yet Claude kept accepting requests for a good while. Is our customer-managed key even being used?**

That behavior is consistent with how customer-managed encryption keys (CMEK) work. When Anthropic can't reach your key, as in an outage of your key management service (KMS), requests that store data under the key might still succeed for up to 1 hour. Past that point they fail, and they keep failing until Anthropic can reach the key again. The hour is an upper bound rather than a guarantee, so failures can begin sooner. On Claude Enterprise, the affected requests include messages in chat and in voice mode.